Suppose a spreadsheet-formatting Skill from an unknown author includes a script that makes a network call its description never mentions. That mismatch between stated purpose and actual operation is the kind of pattern to catch before Claude uses the Skill, along with unusual file access. Finding it takes more than reading `SKILL.md`; scripts, images and other bundled resources need review too. This thorough audit, done with extreme caution, is required for any Agent Skill of untrusted or unknown origin. The right comparison is a software installation, especially for production systems with sensitive data or critical operations.